An IT administrator at a publishing house, Tomás, keeps an Admin API key in his password vault and plans to use it in a script that gives a service account access to the editorial workspace. That plan will not work.

The Claude API's Add Workspace To Service Account endpoint, `POST /v1/organizations/service_accounts/{service_account_id}/workspaces`, does not accept Admin API keys. It requires an OAuth access token that carries the `org:admin` scope. There are two ways to get one. Tomás can log in from the command line:

```bash
ant auth login --scope org:admin
```

Alternatively, the token can come from a workload identity federation (WIF) rule. Either way, the script sends the token in the request's `Authorization: Bearer` header, and the Admin API key stays in the vault for this task.